**Q: The "Chat" and "Cowork" buttons vanished from my message box. Did I lose access to Cowork?**

No. When the message box stops showing the "Chat" and "Cowork" options, it means you have the new Claude experience, which combines chat and Claude Cowork. Every conversation there can take on a Cowork task, so you skip the step of selecting "Cowork." Instructions written for the two-option message box may look different from what you see.

The new experience is rolling out to Pro, Max and Ultra plans. On Team plans (in beta) and on Enterprise plans, it is available where the **Chat and Cowork unified** setting is turned on.